**Trim replayed thinking from the ends only**

An application does not have to send every earlier `thinking` block back to the Claude API, but the ones it keeps must be an unbroken run in their original order. Removing the oldest blocks is one permitted cut, and removing the newest is the other. Leaving a gap, for example keeping blocks A and C while omitting B, or swapping two blocks, fails preserved thinking's chain check even if nothing else in the history changed. The reported kind is then `predecessor_missing` or `predecessor_reordered`.